Enterprise-managed authorization in Claude, which provisions MCP connectors through an organization's identity provider, is a beta feature as of its June 18, 2026 announcement. It is meant for IT and admins and is offered on the Team and Enterprise plans. Organizations need to apply for access.